**How to find what code execution cost each workspace**

Code execution charges are visible in only one of the two endpoints of the legacy Usage and Cost API. The usage endpoint, `/v1/organizations/usage_report/messages`, omits code execution, so the figures must come from `/v1/organizations/cost_report`. These steps assume a Claude Console organization and a Console Admin API key in `ANTHROPIC_ADMIN_KEY`. For a new integration, use the Usage and Cost Analytics API (beta) instead.

**Step 1. Request costs with both groupings.**

```bash
curl "https://api.anthropic.com/v1/organizations/cost_report?\
starting_at=2025-01-01T00:00:00Z&\
ending_at=2025-01-31T00:00:00Z&\
group_by[]=workspace_id&\
group_by[]=description" \
  -H "anthropic-version: 2026-10-21" \
  -H "x-api-key: $ANTHROPIC_ADMIN_KEY"
```

`group_by[]=workspace_id` separates the workspaces, and `group_by[]=description` breaks each one's cost into detail. Grouping by description also adds parsed fields such as `model` and `inference_geo` to the response.

**Step 2. Collect the remaining pages.** Read `has_more` in the response. If it is `true`, pass the `next_page` value back as `page`:

```bash
curl "https://api.anthropic.com/v1/organizations/cost_report?\
starting_at=2025-01-01T00:00:00Z&\
ending_at=2025-01-31T00:00:00Z&\
group_by[]=workspace_id&\
group_by[]=description&\
page=page_xyz..." \
  -H "anthropic-version: 2026-10-21" \
  -H "x-api-key: $ANTHROPIC_ADMIN_KEY"
```

Repeat until a response reports `has_more` as `false`. Both endpoints of the API use this pagination scheme.

**Step 3. Keep the relevant results.** Select those with `Code Execution Usage` in the description field.

**Step 4. Add them up by workspace.** The values are USD decimal strings in cents, so divide each total by 100 for dollars. Report the total under a `null` `workspace_id` as the default workspace.